**Q: Anthropic and NVIDIA: any financial tie, given the OpenShell integration?**

There is one, and Anthropic disclosed it. The Claude changelog entry dated Sep 28, 2026, titled "Claude Managed Agents now works with NVIDIA OpenShell," closes with the sentence "NVIDIA is an investor in Anthropic." The rest of that entry announced that NVIDIA OpenShell, an open source project under the Apache 2.0 license, can serve as the runtime for self-hosted sandboxes in Claude Managed Agents as a public beta.